A database with many tables and columns can be too big to describe in full every time Claude is asked to write SQL from a plain-language question. The Claude Cookbook's Text to SQL guide, dated September 23, 2024, handles this by choosing schema information dynamically: each question triggers a search, and the prompt carries just the entries that match it best. This retrieve-then-prompt pattern is called Retrieval Augmented Generation, or RAG.